**Getting embeddings when building on the Claude API**

A developer adding semantic search to a retrieval-augmented generation (RAG) application needs something that turns questions and document chunks into text embeddings, meaning numerical representations of what the text says. Anthropic currently offers no embedding generation of its own, so that part has to come from another provider. The one that Claude Academy's "Building with the Claude API" course recommends is VoyageAI.